How much a key needs to see determines its read scope in Claude Enterprise (claude.ai) user management. For members, invites and custom roles, an Enterprise Admin API key with `read:members` is enough. For groups, `read:rbac_groups` is the narrow choice. When one key should look at everything, group membership included, while that scope grants no ability to change anything, pick `read:org_audit`: it can call all of the Admin API's user management `GET` endpoints.